**`sessions.events` methods**

`client.beta.sessions.events` handles the events of a session in Claude Managed Agents (beta). In Python and TypeScript it has three methods: `list`, `send` and `stream`. The Go SDK matches the first two as `List` and `Send`, but the streaming method does not simply get capitalized. It is `StreamEvents`, not `Stream`.

```
Python / TypeScript
client.beta.sessions.events.list / send / stream

Go
client.Beta.Sessions.Events.List / Send / StreamEvents
```